**`offline_access` and MCP servers**

`offline_access`, a scope that clients may request when they want refresh tokens, is something Model Context Protocol (MCP) servers SHOULD NOT list themselves. The 2026-07-28 MCP authorization specification for HTTP-based transports names two places where a server, as the protected resource, should omit it: the scope in a `WWW-Authenticate` header, and `scopes_supported` in its Protected Resource Metadata. The stated reason is that refresh tokens are not a resource requirement.